**State detection in the ELA reference of `k12-lesson-plan-creation`**

State detection is the first assessment that the `k12-lesson-plan-creation` skill, included with Claude for Teachers, asks of Claude for an English language arts lesson, and it happens before any question is asked. Claude is told to scan the conversation for a state name, for state-specific codes such as TEKS, SOL, OAS or CA-CCSS, or for the phrase "I teach in [state]." If a signal is found, Claude stores the state, passes it as the jurisdiction in the Learning Commons Knowledge Graph standard lookup, and updates the default standard framework to match.